Keep-tail compaction, the beta pattern that summarizes older turns and keeps recent ones word for word, supports these models on the Claude API: Claude Fable 5.2, 5.1 and 5; Claude Mythos 5.2, 5.1, 5 and Mythos Preview; Claude Opus 5.6, 5.5, 5, 4.8, 4.7 and 4.6; Claude Sonnet 5.6, 5.5, 5 and 4.6; and Claude Haiku 5.5. The set offered on another platform, such as Amazon Bedrock, can be smaller.